**Q: Enterprise admin here. What's the order of steps for moving us to unified Claude?**

Claude Academy lays out the move to unified Claude, which combines chat and Cowork in one experience, as four stages in this order:

1. **Understand the change.** See what changes for your members, then forward that to IT, security and procurement.
2. **Review security.** Send the guide to your reviewer and agree a decision date.
3. **Set up and pilot.** Agree your settings and spend, then start small.
4. **Roll out to everyone.** Tell people what changes and give them a first task.

The security review comes before the pilot, and the pilot comes before the full rollout. These stages are meant for Enterprise Owners, admins and security teams.